A public aquarium's small IT group has a rack in the basement and a cloud account, and it wants an agent to tidy up exhibit-sensor logs on one of them. Nobody there has used Anthropic's agent service, so they assume they must build something on it first.

That step is unnecessary. Self-hosted Claude Managed Agents does not require prior use of the hosted service, and it runs on your own infrastructure, which can be a cloud account or an on-premise data center. You host the service and the sandboxes, while the model runs at Anthropic or at a provider that you choose.

The working model is short: define an agent, start a session, and exchange events with Claude while it works autonomously. To begin, the group contacts its Anthropic account team to request access.